Five tools appear on the Claude marketplace listing of a plugin that serves underwriters, actuaries, product teams and other insurance professionals. Three have names that start with `iso_losscost_`: `iso_losscost_activity_get`, `iso_losscost_experienceindex_get` and `iso_losscost_indications_get`. The other two are `iso_visualizer_skill_include` and `iso_premium_audit_advisory_get`. Together they make up the listed tool set of Verisk Underwriting Intelligence, a plugin for Claude that is available for authorized customers.